/funder-and-grant-research, a Claude for Nonprofits skill in Claude Cowork, needs three things to find funders: a description of the program the money is for, the types of funders or funding opportunities wanted, and the organization's list of current funders. A sample request reads: "Can you find funders that fit [program name], and skip anyone who already funds us? I want a short list so I can decide who to approach first." The result can be a short list of prospective funders with the strongest fit first.